**`[Advisor output truncated at max_tokens=...]` in advice text**

This bracketed notice is text that the Claude Messages API appends to advice cut short by the cap on the advisor tool (`advisor_20260301`, beta). It names the configured cap, as in:

```text
[Advisor output truncated at max_tokens=2048.]
```

Because it sits inside the advice, the executor model that requested the consult receives it in its own context. Your client can see it too when the advisor returns a plaintext `advisor_result`. No marker appears unless `max_tokens` is set on the tool definition.